**Annotated code: routing Managed Agents webhooks by prefix and suffix in Python**

Webhook types in Claude Managed Agents have the form `resource.event`, which lets a handler split the name once and route on the parts. In this Python fragment, `mark_deleted`, `track_run`, `alert_oncall`, `log_iteration` and `refresh` are application functions.

```python
event = client.beta.webhooks.unwrap(raw_body, headers=headers)
data = event.data
resource, _, action = data.type.partition(".")

if action == "deleted":                                   # A
    mark_deleted(resource, data)
elif resource == "deployment_run":                        # B
    track_run(data.deployment_run_id, action)
elif data.type == "vault_credential.refresh_failed":      # C
    alert_oncall(data.vault_credential_id)
elif data.type == "session.outcome_evaluation_ended":     # D
    log_iteration(data.session_id)
else:                                                     # E
    refresh(resource, data)
```

**A.** Deletion comes first because it is the one case with nothing to fetch. It matches sessions, vaults, vault credentials, agents, deployments, environments and memory stores, and the event is treated as final. For `memory_store`, `mark_deleted` should also clear local records of the store's memories and memory versions: they are deleted with it, and this single event is the only notice.

**B.** A scheduled run's `started` event shares its `data.deployment_run_id` with its `succeeded` or `failed` event. `track_run` fetches the deployment run, reading `session_id` after success or `error.type` and `error.message` after failure.

**C.** This type means that an MCP OAuth credential in a vault failed to refresh.

**D.** The outcome grader has finished one iteration, so log one entry per event.

**E.** Everything else fetches current state. `resource` takes one of eight values overall: `session`, `vault`, `vault_credential`, `agent`, `deployment`, `deployment_run`, `environment` or `memory_store`. Six of them offer `.created`, `.archived` and `.deleted`; `session` and `deployment_run` do not follow that trio.